To find out what certain Claude Console API keys are allowed to do, look at the account they act as, because their permissions are identical to that account's. Anthropic offers two key types that follow this rule. The one that acts as its creator is the personal key, and the one that acts as a service account is the service account key.